`ToolError`, or any other exception thrown by a member of the Anthropic TypeScript SDK's beta browser toolset (`browser_toolset_20260801`), has its text read by the model unredacted, and the run continues. Error text should therefore consist of fixed phrases with no paths or URLs, and `String(err)` should never be used. The same applies to `download_failed.error`. `ToolsetUsageError` behaves differently: it signals a mistake in your code or options, propagates, and stops the run.